Suppose a report-generating request to `claude-opus-5-6` sets `max_tokens` to 1024 and supplies a schema through `output_config.format`. If the report runs into that token limit, the response ends early. A refusal can cut a response short as well. Handing such a response straight to a JSON parser skips the signal that explains what happened. Code built on Claude API structured outputs should read the response's stop reason first and parse the JSON only afterward.